**Q: We cut latency on our Claude app, but a teammate looked at the claude-api skill's full eval report and thought the new variant got worse. How did that happen?**

Check which direction the chart and colour scale imply for that metric. Latency, cost and error rate are lower-is-better metrics, and the full report viewer should present them that way. If the Summary chart or the colours suggest that higher is better, a reader's first impression comes out backwards, and your drop in latency looks like a regression. Make the correction in `_state.json` or the runner's `grade` output, then rebuild `report.html`. Before you share it again, look at each lower-is-better metric and confirm that it reads as one.